**Why does Claude Code have a whole tool just for asking me a question? Couldn't it print the question as text?**

Making question-asking a dedicated tool gives the application control over how the question appears and what happens next. Because the question arrives as its own tool call, Claude Code can render it as a modal, present options to choose from, and block the agent loop until the user answers.

This is an example of promoting an action to a tool for the sake of rendering. You can apply it in your own agent on the Claude API: when an action benefits from custom UI, give it a dedicated tool so that your harness, the code that handles Claude's tool calls, gets typed arguments it can display as it likes.